`response.stop_reason == "max_tokens"` is the test for a Claude reply that was cut at its token limit, and it runs after `client.messages.create(...)` has returned normally. In the Anthropic Python SDK, truncation is part of a successful Messages API response, so the check goes on the success path. The `except anthropic.APIStatusError` branch is reserved for requests that failed with an error status.

```python
try:
    response = client.messages.create(
        model="claude-opus-5-6",
        max_tokens=1024,
        messages=[{"role": "user", "content": "Hello!"}],
    )
    if response.stop_reason == "max_tokens":
        print("Response was truncated")
except anthropic.APIStatusError as e:
    print(e.status_code)
```